**Handling a failed approval request in Python**

Starting a Linked billing approval (Claude Platform OAuth beta) means writing the HTTP call and its failure check yourself, as the Anthropic SDKs have no coverage for `auth.claude.com`. Post the pushed authorization request's fields, here in `fields`, and stop when the response isn't successful. On success, hand back the approval URL together with `state` and `code_verifier` for storage. The Python HTTP client used here, `httpx2`, comes with the Anthropic SDK.

```python
import httpx2

response = httpx2.post(
    "https://auth.claude.com/v1/oauth/par",
    json=fields,
    timeout=10,
)
if not response.is_success:
    raise RuntimeError(f"Request failed: {response.status_code} {response.text}")
```